**Worked example: denying `build/` directories on Linux with Anthropic Sandbox Runtime**

Suppose a project on Linux runs its commands under Anthropic Sandbox Runtime (srt) with this filesystem rule:

```json
"denyRead": ["**/build/**"]
```

The entry denies reads of every `build/` directory under the current directory.

**Step 1: expansion.** On Linux, srt accepts the same glob syntax in `denyRead` and `allowRead` as on macOS. It expands the pattern to the entries present when the command is wrapped for the sandbox, listing only directories beneath which the pattern can match. In general, a file that appears afterwards is not covered by a pattern.

**Step 2: mounting.** Because this pattern ends in `/**`, each matched directory holding at least one entry becomes a single tmpfs mount, a temporary filesystem placed over the real directory. A directory listed literally in `denyRead` is treated this way too. A matched directory that is empty at wrap time gets no mount, although a matched symlink to a directory always gets one, on the directory it leads to.

**Step 3: what the command sees.** Inside the sandbox, a mounted `build/` is an empty, writable directory. A command that writes into it still succeeds, but the output goes to the tmpfs and is lost when the command exits. Files added to that directory on the host afterwards are hidden as well.

**Step 4: adding an `allowRead` beneath it.** The allowed path is bound back over the tmpfs, yet every entry under it that the deny pattern matches keeps its own mask. A `/**` pattern matches every entry there, so only what is created beneath the `allowRead` later can be read. Paths from `allowRead` or `allowWrite` are bound back only where they really are, so no directory appears under a second name inside the sandbox.